"Available beta and research preview features" is a Claude Help Center article with a table of the features currently in beta or research preview across Anthropic's products. The table has three columns: Feature, Category and Status. Clicking a feature's name leads to more information about it. Beta and research preview are the labels for Claude features offered before general availability.